**Q: New here. I want to tell Claude something for one turn only, and sometimes hand it an extra tool. Editing `system` and `tools` wrecks my cache. Alternatives?**

The Claude API has append-only forms that leave the cached prefix unchanged:

| Goal | Use |
|---|---|
| New instructions | a `role: "system"` message inside `messages`, instead of editing `system` |
| Different tools | `tool_addition` / `tool_removal` blocks, instead of editing `tools` |
| Text that shouldn't persist | a turn-scoped reminder using `clear_at` |

Your one-turn note is a `clear_at` reminder, and your extra tool is a `tool_addition` block. These forms cover most edits to `system` or `tools`, though not every one, and availability depends on the model. Confirm that yours supports each form before relying on it.